**The practice profile and M&A behavior in the Corporate Counsel Plugin**

Anthropic's Corporate Counsel Plugin (`corporate-legal`, in the claude-for-legal repository) stores each user's configuration in a file called the practice profile:

```
~/.claude/plugins/config/claude-for-legal/corporate-legal/CLAUDE.md
```

Two behaviors of the plugin's M&A module follow from what this file records. The first is the side of the deal. Buy-side and sell-side work are both supported. The practice profile captures which side applies to the deal at hand, and the skills adjust their posture to match.

The second is the route that extraction takes. The `ai-tool-handoff` skill integrates with Luminance or Kira for bulk extraction with a QA layer, but the handoff is optional. When the profile says that there is no tool, all extraction runs through the direct skill.

Coverage is governed by materiality thresholds. Diligence issue extraction, which reads virtual data room documents and reports issues in house format, applies these thresholds. If a threshold says top N by value, extraction does not read every document, so a reviewer should not assume that the whole data room was covered.

The profile is expected to change over time. According to the plugin's README, it "isn't static — it improves as you use the plugin." When an output relied on a default that the user should tune, the skill says so. The correction can be made by running setup again, by editing the file by hand, or by telling a skill to record a new position.